Listed on one AWS offering but not another, and on one Foundry hosting option but not the other: that pattern describes two models' support for mid-conversation system messages, the `role: "system"` entries placed inside a Messages API conversation. Amazon Bedrock (bedrock-runtime) includes them through InvokeModel only, while Claude Platform on AWS omits them. Microsoft Foundry includes them when hosted on Anthropic and omits them when hosted on Azure. Claude Models on Google Cloud (Google managed) also includes them. The two models are Claude Mythos 5.1 and Claude Mythos 5.2.